If a user sits in two mapped Identity Provider (IdP) groups that carry different roles, Claude or Claude Console provisions them at login with whichever role has the higher permissions. Moving that user between groups changes the role or seat type the next time they log in. Losing group access blocks login, but the user stays listed until they try to log in or are manually removed. These are the rules of Just-in-time (JIT) provisioning with group mappings enabled.